**I'm moving with a dog and I really don't want a long drive to work. Can the Zillow plugin for Claude narrow a search by things like that, or is it only price?**

It goes beyond price. According to its listing in the Claude marketplace, the Zillow plugin searches millions of U.S. homes and rentals and offers filters for price, home type, commute time, schools, pets and amenities. The pets filter is the one relevant to your dog, and the commute time filter addresses the drive to work. You also aren't limited to buying, since the listing names rentals as well as homes. Among the plugin's tools, the one named for search is `zillow_property_search`. Keep in mind that the coverage the listing describes is the United States.